**Q: PostCompact matchers: what are the values?**

There are two, and they are the same ones that Claude Code's PreCompact event uses. The matcher is the value in your hook configuration that decides which occurrences of the event run your handler.

| Matcher | PostCompact fires |
| :- | :- |
| `manual` | after the user runs `/compact` |
| `auto` | after auto-compact, when the conversation reaches the auto-compact window, and after idle compaction |

Note that `auto` covers two cases. A PostCompact hook matched on `auto` runs after idle compaction as well as after the conversation reaches the auto-compact window, while a hook matched on `manual` runs only for the `/compact` command.